# How Bubble's AI Features Developed: A Sequence

The Claude customer case study on Bubble, a no-code AI app development platform, describes its AI features arriving in stages.

**Before AI.** Bubble held that non-coders build apps best by speaking to a computer in their own language instead of code. Visual development languages, however, demanded a significant investment of time, and new users often churned before things clicked. Zachary Tessler, AI Engineering Lead at Bubble, later said: "The #1 business challenge we solved was showing value to users faster."

**The page generator.** The team started here.

**The app generator.** Next came a Claude-powered tool that created full working apps from prompts. The case study calls the results immediate: first-week activation doubled, and twice as many users were still active when their first month ended.

**The Bubble AI Agent.** Producing a complete app in a single pass proved insufficient, since users had to iterate on the output to get beyond prototypes and reach real products. Bubble responded with this Claude-powered assistant, which helps users refine and extend their apps inside the editor.

**Benchmarked model upgrades.** Once it had left its previous provider for Claude, Bubble built an internal evaluation suite to benchmark every model upgrade. On moving to Claude Sonnet 4.6, Bubble found that it matched the output quality of larger models at lower cost and with faster response times.

**Work in progress.** When the case study was written, Bubble was integrating its app debugging tools with Claude so that users could fix logic bugs directly. It was also adding multi-modal features, such as sharing app screenshots to iterate on generated UIs.